The shutdown command for Claude's private link to a real estate listings database sat for five and a half minutes, then gave up without uninstalling anything. The engineer is tempted to run the uninstall on its own.

For a Helm install of a Claude Enterprise MCP tunnel stack named `mcp-tunnel`, the uninstall is meant to happen only after the gateway pods are deleted. The sequence scales the deployment to zero, waits up to 330 seconds, and chains `helm uninstall` with `&&`:

```bash
kubectl -n mcp-tunnel scale deployment/mcp-tunnel --replicas=0
kubectl -n mcp-tunnel wait --for=delete pod --timeout=330s \
  -l app.kubernetes.io/instance=mcp-tunnel,app.kubernetes.io/component=gateway &&
  helm uninstall mcp-tunnel -n mcp-tunnel
```

After a timeout, the engineer runs `kubectl -n mcp-tunnel get pods` to look for a stuck pod before trying the commands again. An install with another name uses that name in place of `mcp-tunnel`.